Character offsets counted from 0 are how Claude API citations locate a passage when the underlying document was sent as plain text. Given "The grass is green. The sky is blue.", automatic sentence chunking lets the first sentence be cited as characters 0 to 20 and the second as 20 to 36, where the end value is exclusive. This pairing of sentence chunks and character positions defines the plain text document type, the best fit for prose and other simple text.